Grace inherited an unattended Claude agent from a colleague who left the wholesale bakery's IT team. It is paused, she has been told to switch it back on, and nobody remembers exactly what instruction it starts with.

The agent runs as a Managed Agents deployment, a configured instance of an agent that is bound to an environment, credentials, initial events and an optional schedule. The beta Claude API call `POST /v1/deployments/{deployment_id}/unpause` returns the deployment object, and its `initial_events` array is where Grace should look. Anthropic's example holds one `user.message` event with a text content block:

```json
"initial_events": [
  {
    "content": [
      {
        "text": "Compile yesterday's orders into report.md.",
        "type": "text"
      }
    ],
    "type": "user.message"
  }
]
```

The event's `type` is `user.message`, and `content` is an array of blocks. The instruction is the `text` value of the block whose `type` is `"text"`.